**Starting with video off, audio off or recording on**

To start with video off in the Zoom Meeting SDK for Windows, the flag is `isVideoOff`, and the equivalent for audio is `isAudioOff`. Automatic behavior has two flags of its own: `isAudioAutoConnect` auto-connects to audio and `isAutoRecording` auto-starts recording. A fifth flag, `isDirectShareDesktop`, shares the desktop directly. All five are of type `bool`, and the Zoom plugin in Anthropic's knowledge-work-plugins repository shows them as members of the `JoinParam4WithoutLogin` structure.